"It passed activation, so why is the attach refused?" The question came from a developer at a moving-company estimator whose Amazon S3 bucket was activated as customer-owned storage for Enterprise Frontier Safeguards (beta) on Claude Platform. No workspace had used the bucket yet, and since activation a colleague had pointed its default encryption at a different key.

Activation isn't the last check. When no workspace uses an Amazon S3 bucket yet, Anthropic checks it again at attach time, and it refuses the attach if the default encryption key changed after activation.

How to proceed with another key depends on the setup. With IAM roles created by your own tooling, there is a sequence that starts with deleting the External Storage and ends with registering and activating again. Anthropic's CloudFormation template and Terraform file have no supported way to use another key.